**Custom headers and `anthropic` 1.x: what should I check?**

*We set custom HTTP headers in a few different places with the `anthropic` Python SDK. Before moving from 0.x to 1.x, is there anything to audit?*

Audit each header map, meaning each set of header names and values you supply. They come in through `default_headers`, `extra_headers` and `ANTHROPIC_CUSTOM_HEADERS`, so search for all three names.

Check for two things. One is the same header in duplicate casings, where two names differ only in capitalization, such as `X-Team` and `x-team`. The other is a header value given as `bytes`, for example a `b"..."` literal. Put any match on your upgrade checklist, skipping identically named arguments that belong to other libraries and never reach the Anthropic SDK.